**Q: Our CI step runs `mcp-inspector --cli --method server-card/check` and it's green, so our Server Card is definitely up. Safe to assume?**

Not from the exit code alone. In the MCP Inspector CLI, `server-card/check` treats a `400`, `404`, `405`, `406` or `410` response as meaning that no card is offered, and it skips the remaining checks. Skipped checks aren't failures, so that run exits `0`. A missing card or a mistyped URL therefore passes in CI unless you also check the report.

Exit `15` (`server_card_check_failed`) appears only when a check actually fails. To catch an absent card, have the job inspect the report, which goes to stdout and is available as JSON:

```bash
mcp-inspector --cli --method server-card/check https://example.com/mcp/server-card --format json
```